Siddharth Kovac is designing a database table to mirror the change history of an inventory agent's notes, and he has to decide which columns may be empty.

The rows come from List Memory Versions, a beta endpoint of the Claude API, as `memory_version` objects. Six fields are not optional: `type` (the value `"memory_version"`), `id` (`memver_...`), `created_at` (RFC 3339), `memory_id` (`mem_...`), `memory_store_id` (`memstore_...`) and `operation`. An excerpt with just those:

```json
{
  "id": "memver_011CZkZBJq5dWxk9fVLNcPht",
  "created_at": "2026-03-15T10:00:00Z",
  "memory_id": "mem_011CZkZ9X2dpNyB6YbtxvB6e",
  "memory_store_id": "memstore_01Wf3kQ8tZxB2mVr7HcJ4aNd",
  "operation": "created",
  "type": "memory_version"
}
```

Seven more are optional and can be `null`: `content`, `content_sha256`, `content_size_bytes`, `created_by`, `path`, `redacted_at` and `redacted_by`. Siddharth makes those seven columns nullable.